Whether an owner trusts a newly written skill depends partly on the words in it. "Their words, or they won't trust it" is the short form of the rule. Claude is accordingly told to keep the owner's own terms and to avoid generic business language when it turns a repeated manual task into a reusable skill. This direction is part of `build-agent`, a skill in the Small Business plugin that Anthropic publishes in the anthropics/knowledge-work-plugins repository on GitHub.